**Q: Our OpenTelemetry collector listens on plain `http://` right now. Can I point Claude Desktop at it from the Enterprise Admin Console?**

Not with a plain `http://` address. An OpenTelemetry collector that you set on the Enterprise Admin Console's **Telemetry & updates** page has to use an `https://` endpoint. Make your collector reachable at an `https://` URL first, then enter that URL on the page.

That's the same page where administrators turn Claude Desktop's essential and non-essential telemetry off. The OpenTelemetry export itself goes to your collector only, and Anthropic doesn't store it.